**Edit with Claude** is an option in a Claude plugin's menu in claude.ai and the Claude desktop app. Selecting it opens a conversation that has a prompt about changing that plugin. To find it, open the plugin from your plugins list at claude.ai/customize/plugins/yours and then open its menu. Not every plugin's menu shows the option: **Edit with Claude** doesn't appear for plugins that come from your organization's own marketplaces.